Wei, a graduate student writing research code, wants Claude Code to repeat the same cycle of work until some finishing point is reached. He asks which customization features he should learn first.

Anthropic's June 18, 2026 article "Steering Claude Code" called this kind of setup an agent loop: a repeating workflow that runs until a stop condition is met. It named skills and hooks as the building blocks for designing one. Skills are folders in `.claude/skills/` containing instructions, scripts and resources, whose full body loads when invoked, and they suit procedures. Hooks are user-defined commands, HTTP endpoints or LLM prompts that fire on lifecycle events such as file edits or tool calls. Those two features are where Wei should start, along with deciding what his stop condition is.